A back-end developer at a fitness studio has been asked to add live video classes, but he has no designer and no wish to draw a video chat screen from scratch.

For Zoom's Video SDK, the repository `videosdk-zoom-ui-toolkit-web` provides a prebuilt video chat UI, called the UI Toolkit. Zoom also publishes a sample of the UI Toolkit for each of four front-end choices. React projects have `videosdk-zoom-ui-toolkit-react-sample`, plain JavaScript projects have `videosdk-zoom-ui-toolkit-javascript-sample`, Angular projects have `videosdk-zoom-ui-toolkit-angular-sample`, and Vue.js projects have `videosdk-zoom-ui-toolkit-vuejs-sample`.

The studio's site is written in Angular, so he would open the Angular sample under `github.com/zoom`. All five repositories appear in the curated list of official Zoom samples kept in the Zoom plugin of Anthropic's `knowledge-work-plugins` repository.